To build a monthly summary for a single business unit, a developer at a telecom operator downloads Claude Enterprise activity, chats and sessions for the entire company, then discards the rows belonging to other units.

Most of that filtering can move into the request. The Compliance API offers an `organization_ids[]` filter on three lists: the Activity Feed, chats and messages retrieval, and the remote session list. The filter accepts either identifier for an organization: the `uuid` returned by List organizations, such as `91012d09-e48b-438e-a489-1bebfd8fa6f9`, or the `org_`-prefixed form. He can pass whichever one he has stored.

One list is an exception. The local session list has no organization filter. For local sessions the summary keeps filtering on its own side, comparing each session record's `organization_uuid` with the unit's `uuid`, which is the same value.